# Code Review: An MCP Inspector Check for CI

A pull request added this line to test a Model Context Protocol server with the MCP Inspector on a headless build machine:

```bash
npx @modelcontextprotocol/inspector node path/to/server/index.js --cli --method tools/list
```

**Comment 1: `--cli` is in the wrong place.** The `mcp-inspector` launcher looks for mode flags only at the front of the command line. Here the first token is `node`, which is not `--web`, `--cli` or `--tui`, so launcher parsing ends at once. The default web mode applies, and the later `--cli` is forwarded unchanged with everything else. The CLI client is the scriptable, machine-readable one meant for CI, shell pipelines and coding agents, so move the flag forward:

```bash
npx @modelcontextprotocol/inspector --cli node path/to/server/index.js --method tools/list
```

This version lists the server's tools and exits.

**Comment 2: the mode decides which flags exist.** `--method`, `--transport`, `--server-url`, `--config`, `--catalog` and the OAuth flags belong to the client, not the launcher, and the Web, CLI and TUI clients do not all define the same set.

**Comment 3: add a real tool call.** Against the deployed HTTP server, request JSON and let jq extract the result:

```bash
npx @modelcontextprotocol/inspector --cli https://api.example.com/mcp --transport http \
  --method tools/call --tool-name get_weather --tool-arg city=Boston --format json | jq .result
```

**Comment 4: know where secrets land.** OAuth tokens, OAuth client secrets and stdio `env:` values go to the OS keychain when one is available. Headless and SSH sessions, containers with a mounted volume, Termux, and Linux without libsecret or a Secret Service have none. There the Inspector writes `~/.mcp-inspector/secrets.json`, unencrypted unless a key is supplied. Keeping secrets in memory only is another option.